A chess-analysis site primes Claude with its long coaching instructions before a tournament. To keep the priming call light, the developer gave it different reasoning settings from the real analysis calls, and those calls never reuse what was stored.

Cache pre-warming in the Claude Messages API sends a `max_tokens: 0` request to write a prompt prefix into the prompt cache. The thinking configuration and `output_config.effort` are rendered into the prompt, so a pre-warm with different values can write an entry that real traffic never hits. The fix is to send the same thinking configuration and the same `output_config.effort` in the pre-warm as in the follow-up requests, for instance by building both from shared settings. One limit applies: a `max_tokens: 0` request with extended thinking (`thinking.type: "enabled"`) is rejected with an `invalid_request_error`.